The documentation agent template, one of the templates in the plugin-dev agent triggering guide for Claude Code plugins, is meant for writing or improving documentation for code, especially APIs. Its body section lists two scenarios. "Explicit doc request" covers a user asking for docs on a particular function, endpoint or module. "Proactive docs for new API surface" covers the moment after the assistant has added API endpoints or public functions that have no docstrings.

```markdown
## When to invoke

- **Explicit doc request.** The user asks for documentation for a specific surface (function, endpoint, module).
- **Proactive docs for new API surface.** The assistant has just added new API endpoints or public functions without docstrings.
```